Nightly, a software vendor regenerates an entire product manual as a single batch reply longer than 128K tokens, using Claude Opus 4.6. The developer planning a model change needs to know which other models allow replies that long.

The job relies on a beta of the Message Batches API: with the `output-300k-2026-03-24` beta header, output can reach 300k tokens. Nine models support it:

- Claude Opus 5.5, Claude Opus 5, Claude Opus 4.8, Claude Opus 4.7, and Claude Opus 4.6
- Claude Sonnet 5.5, Claude Sonnet 5, and Claude Sonnet 4.6
- Claude Haiku 5.5

Version numbers deserve a close look. Claude Opus 5.6, Claude Sonnet 5.6, and Claude Fable 5.2 are not among the nine, even though Claude Opus 5.6 is the suggested migration target for Claude Opus 4.6.